Group HD in Zoom Meetings has separate CPU and bandwidth requirements for each resolution, as the HD video resolution guide in the Zoom plugin for Claude sets out. For 720p it needs a CPU at minimum specs and 1.5 Mbps of bandwidth. For 1080p it needs an i7 Quad Core or better and 3.0 Mbps. These figures cover the meetings product, not the SDK.